**Fetching a local session from the Claude Compliance API returns 404, and it's missing from the list too. Could ZDR be the cause?**

It could. When zero data retention (ZDR) is in effect for a local session, meaning one that ran on a user's machine, the Compliance API session endpoints do not return it. You see this in two ways. The session is left out of list results from the local session endpoints (`/v1/compliance/apps/sessions/local`), and the retrieve and messages endpoints both answer with 404 when you ask for it directly.

That matches both of your symptoms. If ZDR applied to that session, its transcript is not available through these Claude Enterprise endpoints.